**I'm an engineer, and I'd skip a purely conceptual talk. My understanding is that the Rogo and Claude webinar gets into how you actually build one of these background agents, including the human's role. Is that right?**

That's right. "Building Long-Running Agents for Finance with Rogo and Claude", the on-demand webinar from Anthropic and Rogo, lists how to build a long-running, event-based agent among its topics. By that term it means an agent that runs in the background, wakes up when something happens and carries work forward unprompted. The building material covers triggers, keeping state across sessions, and tools and computer use. It also addresses where a person checks in, so the human's role is part of the agenda alongside the technical pieces.